**Reading a telemetry destination's whole workspace list**

A workspace list longer than one page is read in a loop. Start with a Claude API request to `GET /v1/organizations/telemetry_destinations/{destination_id}/workspaces` that carries no cursor, which returns the first page. Take the cursor string from the response, send it with the following request, and stop once the cursor comes back null, because null marks the last page. In List Telemetry Destination Workspaces, the opaque cursor arrives in the response field `next_page` and is sent back in the optional query parameter `page`.